If the OpenTelemetry spans from the `anthropic` Python SDK show a request ID, a duration and token counts but no prompt text and no reply from Claude, they were recorded in a mode that omits message content. The names and descriptions of your tools and agents still appear on the spans, so that text does reach your exporter. This behavior of the beta tracing feature corresponds to `content_mode` set to `metadata_only`, which you can confirm by reading `client.open_telemetry`.